REVIEW.md in anthropics/terraform-provider-anthropic tells reviewers that a breaking-change finding should give the compatible alternative when there is one. It names five: deprecate first, accept both spellings for a release, add a state upgrader, narrow the condition, or keep the old default. A state upgrader (`StateUpgrader`) migrates state that Terraform recorded under an earlier schema `Version` so that the newer provider can use it.